**"My sandboxes started, so is cluster DNS blocked?"**

Not necessarily. A self-hosted Claude Managed Agents sandbox on Kubernetes may start normally while a network policy still gives it a route to cluster DNS, and lookups over that route can carry data out. The automatic tests at pod start, known as startup checks, can miss such access. For an answer, use the DNS checks described in the documentation inside your release's archive. Run them when you install, and repeat them after every change to your policies.